**A background task stopped by a process restart**

In a Remote Control session or a cloud session, self-hosted runners included, the process running a background task can restart. The resumed Claude Code process then closes the task left by the earlier process and reports it with the status `"stopped"`. A TypeScript Agent SDK app on v0.3.273 or later can identify this cause, because the `SDKTaskNotificationMessage` sets its `reason` field to `worker_restart`.

```typescript
function explain(message: SDKTaskNotificationMessage) {
  if (message.status === "stopped" && message.reason === "worker_restart") {
    console.log(`Task ${message.task_id} closed after a process restart`);
  }
}
```